The Productivity plugin in the Claude marketplace works with outside tools that the user connects via MCP. Five kinds of tools are named in its listing: chat, email, calendar, knowledge base, and project tracker. Connecting them gives the user two capabilities, which are automatic discovery of action items and syncing of tasks.